Seat details on a concert-ticket site show up only while the pointer rests on something. For price tiers, that something is a labeled icon. For individual seats, it is a bare spot on a drawing. A ticket-scouting agent has to reveal both without clicking.

Two member tools of Claude's browser use tool (`browser_toolset_20260801`) move the pointer. `hover` places it over a `target` without clicking, and that target may be a coordinate or an element reference such as `[ref_2]` from `read_page` or `find`. `mouse_move` moves the pointer to a coordinate and accepts nothing else.

The labeled icon suits `hover` with a reference, and the unlabeled seat can be reached by coordinate with either member. The application executes the move in its own browser, and it may add an `image` block to the result so that Claude receives the outcome without a separate `screenshot` call.